**I'm writing a mock for the Claude API's List Models call. What does one entry in the list look like?**

The API reference's example response for `GET /v1/models` includes a model whose `id` is `claude-opus-5-5` and whose `display_name` is "Claude Opus 5.5". Trimmed to its identifying fields, the entry reads:

```json
{
  "id": "claude-opus-5-5",
  "display_name": "Claude Opus 5.5",
  "lifecycle": "active",
  "line": "opus",
  "type": "model"
}
```

The `id` is the unique identifier, while `display_name` is the human-readable name. `line` names the model line, `opus` here, and `lifecycle` shows the current stage, `active`. `type` is always `model`. Full entries in `data` have further fields, such as `capabilities`, `created_at` and `retires_at`.